A recruiting platform writes job descriptions with Claude for hundreds of employers, and each employer should be charged for its own requests. The developer needs to know how a request gets tied to the right payer.

With Linked billing (beta, on the Claude API), customers pay through their own Claude organization, and the app's operator service account does the billing. This is the non-human account chosen for the OAuth app, and it has two routes.

In the first, the back end uses the service account's own credential and names the employer's user profile. In the second, the back end sends the employer's own OAuth access token. That token counts as the operator account, yet it can bill only that one employer.

The first route serves many employers from one credential, while the second confines each token to a single payer.